**What is lost when a Slack channel leaves Claude Tag**

Taking a channel out of Claude Tag leaves the Slack channel and its messages untouched, but it permanently deletes what Claude Tag held for it. Stored settings and Bundle Targets go immediately. Sessions with their transcripts, memory, routines and artifacts published from the channel follow in the background, and nothing deleted can be brought back. The request that does this in Anthropic's beta Organization API is Remove Slack Channel:

```
DELETE /v1/organizations/claude_tag/slack_channels/{id}
```